**Allowing Opus and Sonnet except Opus 5.5**

An organization that wants its Claude Code users to choose among Opus and Sonnet models, with Opus 5.5 as the one exclusion, needs an allowlist plus a block. The family aliases `"opus"` and `"sonnet"` go in the `availableModels` allowlist, and the ID `"claude-opus-5-5"` goes in `deniedModels`, which blocks a model even when the allowlist covers it. Deploy both in `managed-settings.json`; the block takes effect only from managed settings, on Claude Code v2.1.283 or later.

```json
{
  "availableModels": ["opus", "sonnet"],
  "deniedModels": ["claude-opus-5-5"]
}
```